Drift between sync runs happens when people adjust Claude's Slack settings by hand after the repository's version was applied. A developer who maintains such a sync with the beta Claude Tag API, which is available only to Claude Enterprise organizations, can have most of those edits stopped without breaking the automation. The fix is to ask an organization owner to enable Claude Tag read-only mode. Requests sent through the API still go through while it is on, so the next run works as usual.